**Memory in Claude Managed Agents**

Memory in Claude Managed Agents lets an agent keep notes about a user from one session to the next. The notes live in a memory store, which works like a shared notebook kept for each customer. Claude writes relevant details into it during a session, and they are still there when the same person returns. A shopping assistant can record a customer's size, budget and materials to avoid on the first visit and recall them on the next without being told again. Memory stores are part of the Claude Managed Agents public beta, so the API may change before general availability.